**Q: Salesforce in Claude: read-only lookups, or can it actually change things?**

It can change things. With the Salesforce in Claude plugin, users can update Salesforce without leaving the Claude conversation. The same conversation also covers prepping for meetings, checking pipeline, planning campaigns, and managing quotes and orders. A sales rep, for example, could check pipeline ahead of a meeting and later update Salesforce from that same chat.

Builders get an additional use: they can configure and customize Salesforce through the plugin. All of this activity stays within the existing Salesforce permissions of the person doing it.